About four weeks per exchange was the cost of building session-management software (login, heartbeats, message sequencing, error recovery) at one trading firm in the period before coding agents. Engineers read the protocol, built and tested the component, then put it through expert review and exchange certification. Most of the work felt familiar, "but never quite identically, so the repetition never fully collapsed into reuse." Those words come from David Gross, who is Head of Options Technology at the firm in question, Optiver.